A pet-adoption matcher has a lead agent limited to two shelter sites. Its developer gives a breed-research helper a longer list that adds an encyclopedia, expecting the helper to reach further. It cannot.

In a multiagent Claude Managed Agents session, the lead is the coordinator and the helpers are roster agents. Every `web_search` or `web_fetch` domain list on the path to a thread applies at once: the roster agent's own, those of each agent that called it, and the coordinator's current lists. Allow-lists intersect and block-lists union.

With the coordinator allowing `shelter-a.example` and `shelter-b.example`, and the helper allowing `shelter-b.example` and `breeds.example`, the helper reaches only `shelter-b.example`. A host in any `blocked_domains` list on the path stays blocked.

A roster agent can narrow access but never widen it, so `breeds.example` must be added to the coordinator's `allowed_domains` as well.